**I've got the low-latency voice assistant from the ElevenLabs cookbook working and I'm wondering where to take it. Does the cookbook suggest anything to build next?**

It does. The ElevenLabs <> Claude cookbook in anthropics/claude-cookbooks, which combines ElevenLabs speech processing with Claude's responses, proposes six projects for developers who are comfortable with the voice assistant. They are a Meeting Note-Taker, a Language Learning Tutor, an Interactive Storyteller, a Hands-Free Coding Assistant, a Voice-Activated Smart Home and a Personal Voice Journal. Each appears as a short project idea for you to build yourself.